Before approving a rewritten shipping module, Lars reads the write-up that came with it. It looks thorough, but its author is the same assistant that wrote the code, and he wants a second opinion.

The code-modernization plugin draws this distinction itself. The transformation notes that Claude writes during `modernize-transform`, in `TRANSFORMATION_NOTES.md`, count as Claude's own evidence. The independent re-check is a separate command:

```
/code-modernization:modernize-verify $system $module
```

Lars supplies the system name for `$system` and the module name for `$module`. The verify command re-runs the tests and the comparison of old and new outputs, tries new inputs, and gives one verdict. He can use the notes to understand the mapping and the deviations, and use `modernize-verify` to check the claim that the behavior matches.